**Q: I name everything in snake_case, so I was going to call my Claude Code plugin agent `my_agent`. Underscores are fine in agent names, right?**

They aren't. Under the validation rules in the plugin-dev agent-development skill, an agent identifier (the `name` field in the agent file's frontmatter) may use only lowercase letters, numbers and hyphens. Underscores, spaces and special characters are ruled out. The identifier must also be 3-50 characters long, and it must start and end with an alphanumeric character. The skill's own examples include your exact name as an invalid case:

```
✅ Valid: code-reviewer, test-gen, api-analyzer-v2
❌ Invalid: ag (too short), -start (starts with hyphen), my_agent (underscore)
```

A hyphen is allowed only inside the name, as in `api-analyzer-v2`.